**Why a workspace permission mode has no effect in VS Code**

A starting permission mode such as `plan` that is saved in a workspace's settings is ignored by the Claude Code VS Code extension from v2.1.225 onward. The value has to live in user settings instead. People working in a dev container, an SSH window or a WSL window should put it in VS Code's remote settings. The option subject to this rule is `claudeCode.initialPermissionMode`.